Colleagues can't use a design system you just built in Claude, because at first it is yours alone. To get their review, invite them, and grant edit access to those who should be able to make changes. Each invited person then finds it under the Shared with you heading of their own + > Design system menu. The invitation is sent from the Share control at the top of the design system's page. Claude's design systems feature is in beta for Pro, Max, Ultra, Team and Enterprise and is absent from the Free plan.